The Binder Gauntlet PD-L1 back-test in Anthropic's life-sciences repository comes with caveats about small numbers. It covers nine binders in four formats and thirteen negatives, which are presumed rather than assayed, and it has no error bars. The two orientations of each Fv (antibody variable region) count as one observation. The single-chain Fv constructs are the Binder Gauntlet guide's own and are not a marketed format. KN035 is the camelid-framework domain in PDB 5JDS, and the domain in marketed envafolimab may differ from it.